**The `mcp-quickstart` project folder**

`mcp-quickstart` is the folder that holds the JavaScript project in Anthropic's quickstart "Build your first MCP server for Claude", and every later command in the quickstart runs from inside it. Four commands set it up. The first two create the folder and enter it, `npm init -y` writes a default `package.json`, and `npm pkg set type=module` sets `"type": "module"` so Node.js treats the project's files as ES modules.

```bash
mkdir mcp-quickstart
cd mcp-quickstart
npm init -y
npm pkg set type=module
```